**The Release channel setting on managed devices**

The Release channel setting in Claude Desktop is hidden on a device as soon as any Claude Desktop policy key is set there, and that device follows the Stable channel. It doesn't matter which key the Team or Enterprise administrator sets. A device that was already on the Latest channel keeps its current version until a newer Stable version comes out.